`organization_id` and `organization_uuid` identify the same thing on an `anthropic_access` event, the Access Transparency record in the Compliance API Activity Feed: the organization that the accessed content belongs to. The first uses the tagged `org_...` format and the second is a UUID. The workspace has a similar pair, `workspace_id` (string or null) and `workspace_uuid` (UUID, present when the access was scoped to a workspace). `workspace_uuid` is not a leaf field of the transparency log (beta), so inclusion proofs do not cover it.